**Type hints appearing on functions I never mentioned, plus a new option flag. Claude Opus 4.6. Which prompt lines stop this?**

The scope and documentation rules from Anthropic's anti-overengineering sample prompt, which targets the tendency of Claude Opus 4.5 and Claude Opus 4.6 to build more than was asked:

```text
- Scope: Don't add features, refactor code, or make "improvements" beyond what was
asked. A bug fix doesn't need surrounding code cleaned up. A simple feature doesn't need
extra configurability.

- Documentation: Don't add docstrings, comments, or type annotations to code you didn't
change. Only add comments where the logic isn't self-evident.
```

Your option flag is extra configurability, so the scope rule covers it. The stray type hints fall under the documentation rule, which keeps annotations, docstrings, and comments off code that Claude didn't change. Comments remain allowed where the logic isn't self-evident.